**Q: My code merges a shared default `thinking` config with a per-call override that turns thinking off, and the Claude API now complains about extra inputs. What's the fix?**

Replace the object instead of merging it. The 400 `invalid_request_error` that says "Extra inputs are not permitted" appears when `display`, `budget_tokens` or `block_binding` is sent along with a type that turns thinking off, and a merge can carry those fields over from your defaults. What reaches the API should hold `type` and nothing else.

For Claude Opus 5 or Claude Haiku 5.5:

```json
{"type": "disabled"}
```

For Claude Sonnet 5.5, which takes `"between_tools"` in place of `"disabled"`:

```json
{"type": "between_tools"}
```

All three models accept thinking off only at `high` effort or lower.